A museum's web team removes `acme/exhibits` from the repositories Claude can edit. On the next read, the repository turns up among the read-only ones, where it never showed before.

In claude.ai, a person can give one repository both write and read-only access on a Claude Tag Bundle. Reads through the Claude Tag API, a beta for Claude Enterprise organizations only, show a repository with write access in the write access list alone, which hid the second grant. Once the repository leaves that list, it appears in the read-only list.

Removing both kinds of access means sending both lists without the repository in an Update Bundle Repositories request. Here the Bundle keeps `acme/site` as writable and `acme/docs` as read-only:

```json
{"repositories": ["acme/site"], "read_only_repositories": ["acme/docs"]}
```